**Q: `manual` or `default`? I've seen both for Claude Code's permission mode. Which one is valid?**

Both work in the Claude Code CLI, and they select the same mode. Manual mode, in which Claude Code asks before most file edits, shell commands, and network access, has the config value `default`. The CLI accepts `manual` as an alias for `default` wherever you type the value.

On the command line, these two are equivalent:

```bash
claude --permission-mode manual
claude --permission-mode default
```

The alias is also accepted as the `defaultMode` value:

```json
"defaultMode": "manual"
```

If a list of modes shows `default` and has no entry named `manual`, Manual mode is simply appearing under its config value.